**Decision guide: does the Zoho Billing connector cover a given task?**

The Zoho Billing MCP (Model Context Protocol) connector appears in the Claude marketplace, where its listing says that it enables AI assistants to interact with billing and subscription data using natural language. Three checks compare a task against what that listing claims.

**1. Is the record type named?** The connector can manage customers, subscriptions, invoices, payments and plans. A task about one of these five, such as working with a customer's subscription or with an invoice, falls within the stated scope. The listing also includes "related billing records" without itemizing them, so it does not settle the question for a record type outside the five.

**2. Does the task change anything?** Creating, updating and managing billing operations and records is possible only on the stated condition that the connector has the required permissions. A task that adds a plan or updates a customer needs that condition met.

**3. Does the plan assume a tool for each record type?** Tools are the named operations a connector offers to the assistant, and Zoho Billing lists four: `ZohoMCP_listTools`, `ZohoMCP_getSchema`, `ZohoMCP_getFeatures` and `ZohoMCP_executeTool`. None of the four names refers to customers, subscriptions, invoices, payments or plans. The range of records the connector handles is given in its description, while the tool list consists of these four `ZohoMCP_` entries.